A triage job in Enterprise Frontier Safeguards (beta) can sort each Safety Notice, a message from Anthropic, by the answer it needs. A question is answered through your Anthropic account team, a request to respond is answered by writing the Safety Case's response file, and the remaining kind is a warning. Whatever `respond_by` holds, a time or `null`, the 7-calendar-day period for a Safety Case stays the same. The field to branch on is `kind.type`, with values `question`, `response_requested`, and `warning`.